Turning Markdown into a PDF is the task of the tool `lumin_markdown2pdf`, and its listing in the Claude marketplace says that the resulting PDFs are high-quality and ready "in seconds". Getting a document uploaded is a separate task, handled by `upload_file_to_lumin`, which sends it to Lumin. Both document tools belong to the Lumin extension.